**Email reply to a platform team: "Can we count on interleaved thinking wherever we deploy?"**

Hi Tomás,

Yes, with one exception for two models. Interleaved thinking, meaning Claude's reasoning about a tool result before its next call or answer, has stable availability in seven places:

1. Claude API
2. Amazon Bedrock
3. Amazon Bedrock (bedrock-runtime)
4. Claude Platform on AWS
5. Claude Models on Google Cloud (Anthropic managed)
6. Claude Models on Google Cloud (Google managed)
7. Microsoft Foundry

The exception is the same on all seven. Claude Opus 4.5 (`claude-opus-4-5-20251101`) and Claude Haiku 4.5 (`claude-haiku-4-5-20251001`) interleave only when a request combines extended thinking with the beta, whose header is `interleaved-thinking-2025-05-14`. Extended thinking is deprecated, so please flag any service that still uses either model ID.

You also asked what has to be switched on. For supported models other than those two, such as Claude Opus 5.6, the feature comes as a component of adaptive thinking, and the product decides how it is enabled. With the Messages API it is on by default. With Managed Agents it is always on, because Managed Agents sets adaptive thinking itself.

For your feature inventory, interleaved thinking is eligible for zero data retention (ZDR). Record the caveat next to it: restrictions apply to Covered Models.

Best,
Hana